**Briefing: the PubMed plugin in the Claude marketplace**

*What it is.* PubMed is a plugin listed in the Claude marketplace at claude.com/marketplace/plugins/pubmed. Its listing describes it in one line: "PubMed MCP server for searching biomedical literature and research articles." MCP stands for Model Context Protocol. The stated purpose is search, and the stated subject matter is biomedical literature and research articles.

*What it contains.* Under the heading "What's included," the listing counts a single connector. That connector is also named PubMed, and it connects to this host:

```
pubmed.mcp.claude.com
```

The name PubMed therefore refers to two things on the same listing. One is the plugin as a whole, and the other is the one connector inside it. The page offers an "Add to Claude" link for the plugin and a "Connect PubMed" link beside the connector. Each link opens in a new tab.

*Developer tier.* The plugin's developer tier is Verified. The marketplace defines that label in these words: "Verified plugins come from developers whose identity Anthropic has verified." As worded, the definition concerns who the developer is, and Anthropic is the party that did the verifying.

*Points to retain.* The PubMed plugin is an MCP server for biomedical literature search. Its connector count is one, and the address of that connector is pubmed.mcp.claude.com. Its tier is Verified, which is a statement about the developer's identity.